**`tools/list` piped to `jq -e` as a CI check (MCP Inspector CLI)**

`--method tools/list --format json` makes the Model Context Protocol (MCP) Inspector CLI print a server's tools as JSON, and piping that to `jq -e` tests for a tool by name. Run under `set -euo pipefail`, the pipeline fails the build if the server can't be reached or doesn't expose the tool, here `get_weather`. The server `my-server` comes from the config file `./ci-servers.json`, and `--stored-auth-only` prevents interactive sign-in.

```bash
set -euo pipefail

mcp-inspector --cli --config ./ci-servers.json --server my-server \
  --stored-auth-only --method tools/list --format json \
 | jq -e '.result.tools | map(.name) | index("get_weather")' > /dev/null
```